A long mathematical response can be cut off at the output limit. To keep such a cut from losing anything already written, one Claude Code skill instructs Claude to record its plan and every intermediate result in a notes file before it reasons any further, while it works the problem itself in a single long turn in the user's session. That skill is `/math-proof:solo` from Anthropic's math-proof plugin, which the README recommends starting with because it is lighter than `/math-proof:siege`.